**Q: After `batches.create(...).await?` returns in the Anthropic Rust SDK, the work is finished and I can read the answers, correct?**

No. Awaiting `create` gives you the batch object, but a Message Batch can take up to 24 hours. Poll it until its `processing_status` equals `MessageBatchProcessingStatus::Ended`:

```rust
let batches = client.messages().batches();
let mut batch = batches.create(requests).await?;

while batch.processing_status != MessageBatchProcessingStatus::Ended {
    tokio::time::sleep(std::time::Duration::from_secs(60)).await;
    batch = batches.retrieve(&batch.id).await?;
}
```

Each pass sleeps for 60 seconds and then replaces `batch` with a fresh copy from `retrieve`, which is why the variable is declared `mut`. The sleep depends on Tokio's `time` feature, added with `cargo add tokio --features time`. When the loop exits, fetch the outcomes with `batches.results(&batch.id).await?`.